To set up Claude responsibly, a nonprofit can do three things: record where files and records are kept, show Claude the organization's way of writing, and inform staff about what the AI policy permits. By default, Anthropic does not train its models on that organization's data. These setup steps are part of the Claude for Nonprofits plugin.